**Reading, searching and changing repositories over MCP**

A Large Language Model (LLM) that has to read a Git repository, search through it or manipulate it needs tools for those actions. Within the Model Context Protocol (MCP), the official reference server that supplies such tools is simply called Git. It is one of the seven current reference servers, and `modelcontextprotocol/servers` on GitHub keeps its code under `src/git`.